# Textbook passage: levels of evidence that an MCP tunnel works

A Claude Enterprise MCP tunnel on Kubernetes produces several signals after installation, and they support claims of different strength.

The first group describes the connection. Listing the gateway pods should give `2/2` in the `READY` column for every pod. The log of the `tunnel-client` container adds two more conditions:

```bash
kubectl -n mcp-tunnel logs -l app.kubernetes.io/component=gateway -c tunnel-client --prefix --tail=-1 |
  grep -E "relay authenticated|at capacity"
```

A `relay authenticated` line establishes one thing, which is that Anthropic accepted the connect token. These lines should name your routes, and `at capacity` should be absent. When all three conditions are met, the connection check has passed. The domain and the certificate remain unproven at this point.

Stronger evidence requires traffic. Once an MCP server has been added as a custom connector in claude.ai, a member asks Claude to use one of its tools, and the stack's proxy, the `mcp-proxy` container, logs `request completed`. The relevant line is the one with the connector's hostname in `request_host`. Its `status` field comes from your MCP server.

Timing is part of the interpretation. A `200` or `202` counts when it matches the time of the request, and it means that the tunnel works. A `401` logged before the member has signed in is ordinary behavior and needs no fix. Any other status for the call, or the lack of a line, calls for tracing where the request failed.

An install can therefore show healthy pods, an accepted token and the right route names while still having a wrong domain or certificate. The tool call is the single test that rules this out.